A release manager runs Claude Code cloud sessions on an image that has no GitHub CLI installed, yet she wants Claude to query her repository on GitHub. She was about to rebuild the image only for that.

Claude Code 2.1.288, released on October 2, 2026, added a built-in `gh api` to cloud sessions whose image has no GitHub CLI, so Claude can use `gh api` there without the CLI being added. That release also fixed the built-in sending control characters from file names, jq filters or GitHub errors to the terminal.

Her team has self-hosted runners too, and 2.1.288 improved the built-in `gh api` on those: a refused gh command printed its `gh api` equivalent, `--paginate` followed every page of a repository's lists, and a nested `claude` no longer removed the built-in. On a runner, she adds `--paginate` when she needs a complete list.